Finding out who started a project and when takes two fields. The creator is an object with `type: "user_actor"`, an `email_address` and a tagged `user_id` (`user_...`); it goes null when the person's account no longer exists. The time is an RFC 3339 date-time. Both are null if no creation was ever recorded. Claude Enterprise organizations with a `read:analytics` key get them as `created_by` and `created_at` from the beta Claude API endpoint Get Project Usage, `GET /v1/organizations/analytics/projects`.